Apex-to-`www.` canonicalization, geographic or region routing, and vanity domains that forward to a CDN commonly send a Claude connector's request to a different host, which ends in "Authorization with the MCP server failed." The remedy is to register the URL where the MCP server really listens instead of one that redirects there. To find it, check for a `3xx` status and take the target from the `Location` header in the output of this `curl` command:

```
curl -sI https://your-server.example.com/your-mcp-path
```